Priya has a local copy of the source for the Claude Code feature that shows uncommitted changes beside the transcript, and she wants to see it run from her own folder before reading the code. That feature is the `diff` mod. A mod is a Claude Code plugin whose behaviour lives in a hooks module, and this one can be loaded by pointing Claude Code at its directory:

```sh
claude --plugin-dir /path/to/diff
```

She then types `/diff` inside a git repository that has a modified file. The modified file matters because the pane shows uncommitted changes, one row per changed file with each file's hunks beneath. Typing `/diff` again closes the pane, and each toggle leaves `Diff panel shown` or `Diff panel hidden` in the transcript.